**Claude's connectors tab: adding Linear**

The Claude's connectors tab, found at Organization settings > Claude Tag > Claude's connectors, is where an admin adds Linear to Claude Tag. The steps are:

1. Click **Add**.
2. Select **Linear**.
3. Fill in the connect form.
4. Click **Connect** to save the connector.

If this is the first Linear credential added from that tab, saving turns it on in every workspace and channel, so narrower reach should be considered before step 4.